# Lecture notes: what `cargo add anthropic` leaves switched off

Some abilities of the Anthropic Rust SDK need one more dependency step. That step is either a Cargo feature, an optional part of the crate enabled with `cargo add anthropic --features <feature>`, or a separate crate. The SDK is in beta, and minor releases before 1.0 can include breaking changes.

**Cloud clients use features.** Each cloud platform has its own client in a module under `anthropic::platforms`:

- `foundry` enables `foundry`, for Microsoft Foundry.
- `aws` enables `aws`, for Claude Platform on AWS.
- `bedrock` enables two Amazon Bedrock modules: `bedrock` for `bedrock-runtime` and `bedrock_mantle` for `bedrock-mantle`.
- `google-cloud` enables `google_cloud`, for Claude Models on Google Cloud (Anthropic managed).
- `vertex` enables `vertex`, for Claude Models on Google Cloud (Google managed).

That makes five features for six modules. As an example, once `vertex` is on, import `anthropic::platforms::vertex` and call the builder inside it: `vertex::ClientBuilder::from_env().region("global").project("my-project").build()?`.

**Spans use a feature too.** With `opentelemetry-0_33` enabled, the SDK emits a span for each request. The work is shared: your application registers the OpenTelemetry tracer provider, and the SDK reports to that provider.

**Untyped response fields use a separate crate.** Sending a parameter that the SDK has no type for takes `extra_field()`. Reading an untyped response field requires `cargo add serde_json`, which lets you turn the message into JSON:

```rust
let params = params.extra_field("new_parameter", true);
let message = client.messages().create(params).await?;
let fields = serde_json::to_value(&message)?;
println!("{}", fields["new_field"]);
```

A response without that field prints null. The two field names here are placeholders.